**Q: ERP scope not configured in Claude for Manufacturing. What happens?**

It depends on which part of the scope is unset. If plant parts and locations are missing, `data-consolidate` and every other ERP reader report "scope not set" as a gap and pull nothing whose scope they would have to guess. They offer the item prefix they saw as a question.

If the part revision location is unset, the revision check in `supplier-quote-request` and `quote-build` says where it looked and that the ERP's revision location is not set, and its hard stop holds.

With no work order source set, `data-consolidate` treats the ERP as the source. Where the ERP returns none, it says so once rather than reporting every MES row as unmatched.